`/maker-setup` is the slash command that runs onboarding in Anthropic's cwc-makers plugin for Claude Code. The user connects an M5Stack Cardputer-Adv over USB-C and types:

```
/maker-setup
```

Claude then clones the `moremas/build-with-claude` repository, detects the device, flashes UIFlow 2.0 firmware onto it, and installs an app bundle made up of Claude Buddy, Hello and Snake.